Today's snow report sits at the very top of the prompt for a ski resort's concierge agent, above pages of trail and lodging details that rarely change. The developer tried flagging various blocks for reuse by trial and error, and the Claude API bill barely moved.

Prompt caching's `cache_control` markers, called breakpoints, should be placed by design instead of improvised. Caching matches on a prefix, the leading input that is shared and byte-stable across requests. Dynamic content above a breakpoint, like that snow report, is a known cache-breaker.

A sound design classifies each input by stability and keeps changing content below the breakpoint. It then follows an established pattern: for agent loops, one explicit breakpoint on the static prefix plus top-level automatic caching for the tail. He should also audit for other breakers, such as changing `thinking` or top-level `effort` between requests, switching `speed`, or switching models mid-conversation.